**Our company holds more than one account with the same SaaS vendor. How does the vendor's auth server know which account my agent's token is for?**

You tell it through `aud_tenant`. With workload authorization grants in Claude Managed Agents (beta, by request), Anthropic sends a signed grant to the MCP server's authorization server in exchange for an access token. The grant's issuer identifies your organization, and it is the same for every account you hold, so it can't single one out. A single authorization server often serves many accounts.

The field name abbreviates "audience tenant": the audience is the authorization server receiving the grant, and the tenant is your account there. Put that account's identifier, for example `acme-prod`, in `aud_tenant` on the `wag` credential, and the server can issue the token for the correct account.